**From a `401` refusal to discovered OAuth endpoints**

A first connection refused with `401` is the expected opening step when a remote MCP server requires authorization. If a `WWW-Authenticate` header comes with the refusal, its `resource_metadata` value is the URL of the protected-resource metadata, and required scopes may be listed too, though they are optional. Which endpoints to use and which grants are supported is then learned by fetching two sets of metadata, one for the protected resource and one for the authorization server. These are the first two steps of the MCP Inspector's OAuth flow.